Two workloads share one codebase at an audiobook publisher. One queues a large pile of jobs that each ask for a very long adapted script, with the length ceiling set as high as Claude Opus 4.6 would accept. The other is a live editor's helper that requests the speedier serving option.

For Claude Opus 5.6, the queued jobs are batch requests, and each one must be limited to 128,000 output tokens. Any script that needs more has to be divided among several requests. The cap is a migration step for code from Claude Opus 5.5, 5, 4.8, 4.7, or 4.6, and from Claude Sonnet 5.5 or 5.

The speedier option is fast mode. Requests that ask for it need checking when the starting model is Claude Opus 5.5, 5, or 4.6, so the editor's helper goes on the review list too.